Samuel maintains an agent with its own conversation loop, full of custom logging and queueing, and he does not want to hand that loop to a helper just to let Claude use a browser.

The beta browser toolset (`browser_toolset_20260801`) in the Anthropic TypeScript SDK works without the tool runner. He passes `browser.toJSON()` in the `tools` of `client.beta.messages.create()`, then answers each browser `tool_use` with `browser.toolResult()`. A refusal or failure comes back as an `is_error` result, and after one his loop must not run the turn's later browser actions:

```ts
const content = 'Not executed: an earlier action in this turn failed.';
const results: Anthropic.Beta.BetaToolResultBlockParam[] = [];
for (const use of message.content) {
  if (use.type !== 'tool_use' || use.toolset_name !== browser.toolsetName) continue;
  const { id: tool_use_id, toolset_name } = use;
  if (!results[results.length - 1]?.is_error) results.push(await browser.toolResult(use));
  else results.push({ type: 'tool_result', tool_use_id, toolset_name, is_error: true, content });
}
```

Here `browser` is his driver instance and `message` is the reply.